Tomasz writes software on a Mac, and his teammate Hana works on Windows. Their company is on Claude Enterprise, and both wanted Claude to see the screen and operate their approved apps from their coding sessions. In November they had read that this wasn't possible.

That limit came from Anthropic's November 20, 2026 changelog entry on the computer use beta for Team and Enterprise plans, which excluded Claude Code. A December 10 update to the same entry announced that computer use now also works in Claude Code, in these places:

- the Code tab of Claude Desktop, on Mac and Windows
- the terminal, on Mac

Tomasz can use either place. Hana uses the Code tab, since the update names the terminal only for Mac. An Owner or Primary Owner must still have turned computer use on.